A beekeeping supplier runs an advice chat on the Claude Messages API and resends the whole season's discussion with every question. Its developer wants Claude's side to hold the conversation between turns and expects to learn a new endpoint and a new response format.

Neither is needed. Message threads, a beta feature of the Messages API, keep a conversation on the server for a short time. They use the same `POST /v1/messages` call with one extra request field, `thread`, and the reply is the usual message, so existing parsing code keeps working.

The call also needs the beta header value `message-threads-2026-08-12`, and it belongs on every request of the thread, follow-ups included:

```
anthropic-beta: message-threads-2026-08-12
```

The opening request adds `"thread": {"type": "create"}` to its body, and later requests send only the new messages.